**Rolling out MCP across an organization with admin controls**

An organization that wants an enterprise-grade Model Context Protocol (MCP) implementation in Claude Desktop, and also wants fine-grained admin controls over it, has a feature built for that combination. The MCP server is packaged as an installable unit that runs locally on each user's machine, and organization owners control which packages users can access. These packages are desktop extensions.